**Q: Which auth types for a remote MCP server does Claude accept out of the box?**

A: Three types are supported by default. `oauth_dcr` is OAuth 2.0 with Dynamic Client Registration, as defined in RFC 7591. `oauth_cimd` is OAuth 2.0 with a Client ID Metadata Document. `none` is an authless server that has no authentication and accepts requests from anyone with its URL. Other types exist with their own conditions: `oauth_anthropic_creds` needs the client entered in the developer portal, `custom_connection` requires contacting `mcp-review@anthropic.com`, and `static_headers` is available on custom connectors on Free, Pro, Max, Ultra, Team, and Enterprise plans.